**Fallback from Claude Fable 5 to Opus 4.8**

Fallback means retrying a request on another model after Claude Fable 5's safety classifiers block it. API customers who call `claude-fable-5` should configure fallback to Opus 4.8, whose model ID is `claude-opus-4-8`. Two approaches exist. The recommended one is the built-in server-side fallback feature, enabled with a beta header and available on the native Claude API and Claude Platform on AWS. The alternative is client-side fallback logic built on the Anthropic SDK helpers.